**Which deck problems must be fixed, and which should be**

Deciding what to fix before a deck goes to a client depends on how serious each problem is, and Anthropic's Pitch Agent plugin answers with three tiers. Anything in the top tier has to be corrected before client delivery; it is named Critical. The middle tier, Important, covers things that should be fixed. The lowest tier, Minor, is for polish items. This scale is the severity classification of the ib-check-deck skill in the anthropics/financial-services repository.